**Q: So I'm pushing frames into a Zoom Video SDK session from a loop, and I'm wondering how to keep a steady pace. What does the Zoom plugin's example do?**

It sleeps only for the time left over in each frame. The send loop in the Send Raw Video example for Windows, from the Zoom plugin in Anthropic's knowledge-work-plugins repository, computes a frame interval of `1000 / m_fps` milliseconds. It times each frame with `std::chrono::steady_clock`, subtracts the elapsed time from the interval, and calls `std::this_thread::sleep_for` only when the remainder is positive. The loop keeps running while the sending flag is true and the sender is non-null.

```cpp
auto frameInterval = std::chrono::milliseconds(1000 / m_fps);

while (m_sending && m_sender) {
    auto startTime = std::chrono::steady_clock::now();
    // generate and send the frame
    auto elapsed = std::chrono::steady_clock::now() - startTime;
    auto sleepTime = frameInterval - elapsed;
    if (sleepTime.count() > 0) {
        std::this_thread::sleep_for(sleepTime);
    }
}
```